Snowflake is a customer of Yoodli, the Claude-based platform for AI sales roleplays. According to Anthropic's Yoodli case study, Snowflake recovered more than 1,600 manager hours per quarter, time that managers had previously spent running manual, repetitive roleplay sessions. The company also reached 94% participation across more than 3,000 sales reps.